Before a venture capital fund sends in an application to partner with Anthropic, its general counsel reads the terms. He wants to know two things: whether meeting the listed criteria guarantees acceptance, and whether the fund would be told why if it were turned down.

For the Anthropic VC Partner Program, which is Anthropic's program for venture capital (VC) firms backing fast-growing, AI-native startups, neither is promised. Anthropic states that "Eligibility is determined at Anthropic's sole discretion," so the decision belongs to Anthropic alone. Anthropic also reserves the right to modify the criteria it uses to evaluate VC partners, and to reject any application without providing specific reasons for that determination. The counsel can therefore advise the partners that a strong match with the current criteria does not secure a place, that the criteria may change, and that a rejection may arrive with no specific reasons attached.